A webinar producer named Halima records a test session for a client's product demo, and the upload to the client's S3 bucket fails. She needs to know what to look at first.

Halima's setup is Zoom Video SDK BYOS (Bring Your Own Storage), which uploads recordings directly to Amazon S3 using either an AWS access key or an IAM role. For a failed upload, the BYOS guide in the Zoom plugin of Anthropic's knowledge-work-plugins repository gives invalid credentials as the cause. Its fix is to verify the access key or the IAM role.

Which one she checks depends on the authentication method chosen during setup. With an AWS access key, that means the **Access Key ID** and **Access Secret Key** entered in the Zoom portal. With Cross Account Access, it means the role whose ARN has the form `arn:aws:iam::YOUR_AWS_ACCOUNT_ID:role/ZoomArchivingRole`.